**Decision guide: does UI5 TypeScript Conversion match your project?**

Three questions settle whether the Claude marketplace plugin called UI5 TypeScript Conversion fits a piece of work, going by how its listing describes it.

1. **Is the project a UI5 project?** The plugin is described as a SAPUI5 / OpenUI5 plugin, and the projects that it works on are UI5 projects. Its listing mentions no other framework.

2. **Is the code in JavaScript, with TypeScript as the goal?** The stated direction of conversion runs from JavaScript to TypeScript. A team holding a JavaScript-based SAPUI5 or OpenUI5 project and wanting it in TypeScript matches that description. A UI5 project already written entirely in TypeScript has nothing of this kind left to convert.

3. **Will a coding agent do the work?** UI5 TypeScript Conversion is a plugin for coding agents, and its listing names Claude as the agent in one of its two descriptions.

When all three answers are yes, the plugin's stated purpose covers the task. It can be found in the Claude plugin marketplace at claude.com/marketplace/plugins/ui5-typescript-conversion, where the page provides an install option and a link to the plugin's source code.